**My manager asked me to pull our organization's Academy sign-ups into a report. Can the Anthropic Python SDK fetch those, and what are they called there?**

The SDK calls them enrollments, and they sit under the organization namespace. `client.organization.academy.enrollments.list(**params)` lists an organization's Academy enrollments by sending GET /v1/organizations/academy/enrollments.

```python
enrollments = client.organization.academy.enrollments.list()
```

With `client` as your SDK client, the call returns `SyncPageCursor[AcademyEnrollment]`, a cursor-paginated page whose items are `AcademyEnrollment` objects. The method takes no positional ID, so any request parameters go in as keyword arguments.